**Schema sketch: storing Claude rate limits in two database tables**

A team snapshots responses from Claude Platform's Rate Limits API (Admin API credentials required) into a relational store. The response shapes decide the columns and which of them may be null.

*Table `org_limits`*, filled from `/v1/organizations/rate_limits`. Entries there have `"type": "rate_limit"` and an `id`, and each limit is a bare `{type, value}` pair, giving one row per entry and limiter. Anthropic's example response yields these rows; the numbers illustrate one response only:

| Group | Limiter | Value |
|---|---|---|
| Claude Opus 5.5 | `requests_per_minute` | 4000 |
| Claude Opus 5.5 | `input_tokens_per_minute` | 10000000 |
| Claude Opus 5.5 | `output_tokens_per_minute` | 800000 |
| Claude Opus 4.x | same three limiters | 4000, 10000000, 800000 |
| batch | `enqueued_batch_requests` | 500000 |

The two Opus groups show equal figures but are distinct entries, so rows must not be merged by value. The batch entry forces two nullable columns: its group, `{"type": "batch", "id": "rlg_01Wn3pBz6kCg9vHtQ7mLxD5a"}`, has no `display_name`, and its `models` is `null`.

*Table `workspace_overrides`*, filled from the default response of `/v1/organizations/workspaces/{workspace_id}/rate_limits`. These entries have `"type": "workspace_rate_limit"` and no `id`; they carry `workspace_id` and `rate_limit_id`. In the examples, `rate_limit_id` equals the `id` of the corresponding organization entry (`rlt_01NwFawrTvAijwqn8AjKVBPS` for "Claude Opus 5.5"), and `group` and `models` repeat that entry's values.

Each override row needs two more columns than an organization row. One holds `source`, which is `{"type": "workspace"}` in this response. The other holds `org_limit`, the organization's value for the same limiter, and must accept `null` for a limiter type that the organization hasn't configured.